**Q: We have a cheap Claude model running our agent loop and asking a frontier model for help on tough calls. I lowered effort to save more and our scores fell off. Why?**

Check the consult rate, meaning how often the cheap model (the executor) asks the advisor. It is the fragile variable in this advisor pattern. Lowering effort can take a pairing from consulting on most tasks to consulting on almost none, and the pairing then scores below the executor alone.

Gating the consult well requires a cheap signal that marks the hard cases. Telling the executor to recognize them itself is a weak fix, because spotting a hard case demands the very judgment that the executor is missing.